**Q: Deleting a file or cancelling a batch changes things, so those would be Admin Activity logs, right?**

They're Data Access. The `claude.googleapis.com` service behind Claude Models on Google Cloud (Anthropic managed) has two audit log types, Data Access and Admin Activity. Data Access is the default: a route has that type unless it's specifically marked otherwise. The Messages, message batches, models, files and skills routes all follow the default, whether they read or write. So `DELETE /v1/files/{file_id}` and `POST /v1/messages/batches/{message_batch_id}/cancel` have the same log type as `GET /v1/models`. Data Access logs need to be turned on, so enable them if you want audit records of these calls.